Lucía sets up new customers for a tutoring platform. One customer's encryption key has been "in progress" for a while, and she can't tell whether things are simply moving along or something has gone wrong.

The Claude API's Google-managed data controls for Claude on Google Cloud's Agent Platform show the difference. When a region's status under `cmek` (the customer-managed encryption key control) is `pending`, its `error` field says why the latest validation attempt failed. It is `null` when no attempt has failed:

```json
{ "type": "pending", "effective_external_key_id": null, "error": null }
```

A status like this one has no failure to report. If `error` held text, Lucía would have the reason to pass to the customer. She reads the status with `GET /v1/user_profiles/{user_profile_id}/providers/google/data_controls`, a beta endpoint requiring `google-managed-data-controls-2026-09-01` in `anthropic-beta`.